**Keeping vault credential secrets out of the server database**

By default, the secret of a vault credential on a self-hosted Claude Managed Agents server goes into the server's own database. An operator who prefers an external secret manager can have the database keep just a reference. The secret itself then lands in the manager, under a name prefix reserved for the server. This applies to each new vault credential that the server stores after the change. To turn the behavior on, add a `secret_store` section for your secret manager to the server's settings file.